**I'm designing allowlists for several subagents in Claude Managed Agents. How do I make sure none of them ends up with a web tool that can't reach anything?**

Make each subagent's list fit within the main one. For every agent in the `predefined_agents` list of `subagents`, keep its `allowed_domains` inside the `allowed_domains` of the session's agent. Managed Agents (beta) lets `web_search` or `web_fetch` reach a host only if all applicable allowlists cover it, and lists with no common domain make every call fail with a `url_not_allowed` error containing `no domain is permitted`.

As an example, if the session's agent allows `example.com`, a subagent that allows `docs.example.com` fits inside, because a listed domain covers its subdomains. A subagent that allows only `example.co.uk` has no overlap with that list.